Claude for Excel, the Excel add-in for Pro, Max, Team, and Enterprise plans, supports both connectors and Skills. Connectors pull external context into a workbook; examples include S&P Global, LSEG, and Daloopa. Skills apply reusable task recipes, and enabled Skills are applied automatically during work. After the September and October 2026 Microsoft 365 updates on Windows, some users were missing their uploaded skills and chat history in the Claude add-in.